**Putting bold text or a link in a Jira description**

To format an issue description or a comment through Jira Cloud's v3 REST API, the text has to be expressed as structured JSON. Formatting is attached to individual `text` nodes through `marks`: `strong` makes text bold, and a `link` mark takes its target in `attrs.href`. Those text nodes sit inside blocks like `paragraph`, all under the root `{"type": "doc", "version": 1, "content": [...]}`. The jira plugin in Anthropic's claude-tag-plugins repository documents this structure, which is called Atlassian Document Format (ADF).

```json
{"type": "text", "text": "bold", "marks": [{"type": "strong"}]}
{"type": "text", "text": "PROJ-99", "marks": [{"type": "link", "attrs": {"href": "https://..."}}]}
```